Getting a cookbook listed in `registry.yaml` is one of the checklist items in the anthropics/claude-cookbooks pull request template, and a contributor has two ways to do it. One is to add the entry to the file by hand. The other is to run a command with the notebook's path. The checklist line names both:

```markdown
- [ ] Added entry to `registry.yaml` (run `/add-registry <notebook-path>` or add manually)
```

The command in question is `/add-registry`, and `<notebook-path>` stands for the location of the notebook being registered.